**`OfBetaManagedAgentsAgentWithOverridess` and five other respelled Go fields**

`OfBetaManagedAgentsAgentWithOverridess` is a beta union field name with a stray `s`, one of six that the latest Claude Go SDK version corrects. Older v2 versions keep the old spelling.

| Older v2 | Latest version |
| --- | --- |
| `OfBetaManagedAgentsAgents` | `OfBetaManagedAgentsAgent` |
| `OfBetaManagedAgentsAdvisors` | `OfBetaManagedAgentsAdvisor` |
| `OfBetaManagedAgentsMultiagentSelfs` | `OfBetaManagedAgentsMultiagentSelf` |
| `OfBetaManagedAgentsAgentWithOverridess` | `OfBetaManagedAgentsAgentWithOverrides` |
| `OfBetaManagedAgentsModelConfigsEffortBetaManagedAgentsEffortLevel` | `OfBetaManagedAgentsModelConfigEffortBetaManagedAgentsEffortLevel` |
| `OfContainers` (beta unions only) | `OfContainer` |

Constructors named after the first two fields lose the `s` as well, and the other four have no constructor in v2. If Go reports a name as `undefined` or as an `unknown field`, try the other spelling.